2,048 characters is the cap that Claude Code places on the descriptions of MCP tools and on the instructions an MCP server provides. Release 2.1.280 of Anthropic's coding tool gave users a way to change that number, with one setting that affects all MCP servers in a session together. The setting is this environment variable:

```
CLAUDE_CODE_MAX_MCP_DESCRIPTION_LENGTH
```